**Which headers a Zoom listener or renderer delegate includes**

A header for an auth event listener or a renderer delegate in a Zoom Windows SDK app opens with `<windows.h>` and `<cstdint>` and brings in `ZOOM_SDK_NAMESPACE` with a `using namespace` line. For the auth listener, the SDK include is `<auth_service_interface.h>` and the base class is `IAuthServiceEvent`. For the renderer delegate, two SDK includes are needed and the base class is `IZoomSDKRendererDelegate`. The Zoom plugin's build-errors guide, in Anthropic's knowledge-work-plugins repository, calls these classes `AuthServiceEventListener` and `ZoomSDKRendererDelegate`.

```cpp
// Renderer delegate: SDK includes and class
#include <rawdata/rawdata_renderer_interface.h>
#include <zoom_sdk_raw_data_def.h>

using namespace ZOOM_SDK_NAMESPACE;

class ZoomSDKRendererDelegate : public IZoomSDKRendererDelegate {
public:
    // ... methods ...
};
```